Changing whether Anthropic's reviewers can look at a workspace's automated safety findings requires the Organization Admin role, and the new setting may not be in force for as long as 2 hours. On Claude Platform on AWS and Claude Models on Google Cloud (Anthropic managed), disabling it is possible solely by using Enterprise Frontier Safeguards. The setting is Anthropic Human Review, and it is configured at platform.claude.com/data-controls/retention, the Data retention page.